**Plan mode and `sandbox.autoAllowBashIfSandboxed`**

Plan mode in Claude Code turns off the effect of `sandbox.autoAllowBashIfSandboxed`, the setting that normally lets the sandbox substitute for the Bash prompt. Without an ask rule, the built-in read-only commands still run without prompting, and any other shell command goes through the regular permission flow while planning continues. With a bare `Bash` ask rule, every Bash command prompts, including sandboxed read-only commands, the same as outside sandboxing.